**Adding connectors to an organization report**

Members of a Claude Enterprise organization use connectors and can ask for new ones. Records of both live in the Admin API rather than the Compliance API, yet a Compliance Access Key scoped with `read:compliance_org_data` can read them with direct calls while the Compliance API is turned on. Confirm first that the organization doesn't have HIPAA readiness enabled, since that setting makes the feature unavailable. The interface to call is the Connectors API, currently in beta.